The `/validate-data` skill in Anthropic's Data Analyst plugin recommends version control for analyses through four practices. Queries and code are saved in version control (git) or a shared docs system. The date of the data snapshot used is noted. If an analysis is re-run with updated data, what changed and why is documented. Recurring analyses link to their prior versions for trend comparison.